**One list of variables that request headers may use**

Yusuf leads a payments team whose Claude Code setup has accumulated several HTTP hooks, hooks that send a web request at a lifecycle point. Each can insert environment variables into its headers, and he has been reading every hook to see which ones it uses. He wants a single limit.

The `httpHookAllowedEnvVars` setting is an array of environment variable names that limits this header interpolation:

```json
{
  "httpHookAllowedEnvVars": ["MY_TOKEN", "HOOK_SECRET"]
}
```

A covered hook can use a variable only when two lists both name it: the hook's own `allowedEnvVars` and this key's list, merged across settings files. Naming `MY_TOKEN` here doesn't grant it to a hook that omits it. The key is unset by default, in which case each hook's own `allowedEnvVars` list applies. Covering organization-deployed hooks requires setting it in managed settings.